**Decision guide: built-in tools, custom tools or the MCP connector?**

An agent in Claude Managed Agents (beta) can get its capabilities by three routes. The choice depends on where the tool comes from and who executes it.

*The task involves shell commands, sandbox files or the web.* Use the built-in toolset. Claude calls these tools autonomously inside a session, and you set which are available through the agent's `tools` array. The set covers running commands (`bash`), reading and writing sandbox files (`read`, `write`), string replacement in a file (`edit`), finding files by glob pattern (`glob`), regex search of text (`grep`), fetching a URL (`web_fetch`) and searching the web (`web_search`).

*The operation lives in your own code.* Define a custom tool. Your application runs a user-defined tool separately and sends the result back, and Claude uses that result to carry on with the task.

*The tools already exist on an MCP server.* Use the MCP connector instead of defining custom tools for them.

*The agent runs on Amazon Bedrock and needs the web.* The built-in web fetch and web search tools are not offered on that platform. For web search, the agent can use AWS's Web Search Tool, reached through Amazon Bedrock AgentCore Gateway.

As an example, an agent that fixes failing builds and then looks up an order record in an internal system would take `bash`, `grep` and `edit` from the built-in set. The lookup would be a custom tool that the application executes, or it would come through the MCP connector if an MCP server already provides it.